Far from any large tech hub, a solo founder is building a scheduling product on Claude and would like to put her questions to people at Anthropic without traveling. Because her company is a Claude Startups member, one benefit fits that wish. The expansion that Anthropic announced on October 6, 2026 lets members get virtual office hours with Anthropic's Applied AI team.

The sessions are virtual, so her location is not the obstacle, and the people on the other side are Anthropic's own Applied AI team. Office hours were one of four benefits in that announcement, alongside a free year of the Claude Team plan for companies new to Team, a one-time $1,000 credit for the first-party Claude API, and partner offers.